**Q: I've got a few key numbers, a before/after and a sequence of steps to show. What does Claude's pptx skill suggest for putting that kind of thing on slides?**

The pptx skill in Anthropic's anthropics/skills repository suggests three ways for Claude to display data, and they line up with those needs.

Key figures suit large stat callouts, which are big numbers set at 60-72pt with small labels below them. A before/after fits comparison columns, a format the skill also suggests for pros and cons or for side-by-side options. A sequence of steps can become a timeline or process flow, drawn with numbered steps and arrows.